**Q: I haven't written any config for the Anthropic Sandbox Runtime yet. My understanding is that it still runs without one and just locks things down by default. Right?**

Yes, the settings file is optional. When there is no file at `~/.srt-settings.json`, the `srt` command runs with built-in defaults. Under those defaults the sandboxed process has no network access and cannot write outside the default write paths.

Reads are the exception to the lockdown: the defaults leave them unrestricted. If you want to keep the process away from certain files, you need a settings file with read rules such as `denyRead`. These defaults apply when the file is absent. A file that exists but is empty, unreadable or invalid makes `srt` exit with an error instead.